Four headings, `## Code Quality`, `## Testing`, `## Documentation` and `## Security`, organize a sample list of review items such as "DRY principle followed", "Test coverage > 80%", "CHANGELOG.md updated" and "No hardcoded credentials". The list stands for a team's own criteria and sits in the prompt of the "Custom PR Review Checklist" example in the Claude Code Action solutions guide. That example lets Claude post feedback with `--allowedTools "mcp__github_inline_comment__create_inline_comment,Bash(gh pr comment:*)"`.